Elena's employment contract gives her company rights to the code she creates. She wrote a fix for Anthropic's claude-tag-plugins project that falls under those rights, and she is unsure whether she is allowed to offer it.

Section 4 of the project's Individual Contributor License Agreement (CLA) v2.2, "Legal Entitlement", has her represent that she is legally entitled to grant the license. When an employer has rights to intellectual property she creates that includes her Contributions, she also represents that one of three things is true:

- She has received permission to make Contributions on behalf of that employer.
- Her employer has waived such rights for her Contributions to Anthropic.
- Her employer has executed a separate Corporate CLA with Anthropic.

Any one of the three satisfies the section, so Elena's step is to confirm with her employer which applies.